**Both of my numbers, passed and total, come out lower than the Security posture page's. Is there a field in the Compliance API response listing what was skipped, so I can pad them?**

No such field exists. The Security posture response leaves out some controls that the page counts and does not name them, which explains why both numbers can be lower. Don't pad the passed figure: an omitted control must not be counted as Passed.

A partial check is possible if you keep the organization's earlier responses. Compare the `id` values across them, and you will find any control that an earlier response listed and this one omits. A control that no response has ever listed stays invisible to that comparison.